# Spelling table: mid-loop helpers of the tool runner by language

The tool runner, the beta SDK feature that automates Claude's tool-calling loop, has helpers for changing the tool set and for compacting (shortening) the conversation while a task is under way. Their names follow each language's conventions.

| SDK | Add tools | Remove tools | Compact on demand |
|---|---|---|---|
| Python | `add_tools()` | `remove_tools()` | `compact_before_next_turn()` |
| TypeScript | `addTools()` | `removeTools()` | `compactBeforeNextTurn()` |
| PHP | `addTools()` | `removeTools()` | `compactBeforeNextTurn()` |
| Java | `addTool()` | `removeTool()` | `compactBeforeNextTurn()` |
| C# | `AddTools()` | `RemoveTools()` | `CompactBeforeNextTurn()` |
| Go | `AddTools()` | `RemoveTools()` | `CompactBeforeNextTurn()` |

Java's tool helpers are singular. Ruby writes the compaction helper as `compact_before_next_turn`. Rust has no row because its SDK doesn't include a tool runner, and Rust applications use the manual loop for tool use.

## Conditions for the tool helpers

Three things must be true before you add or remove tools. The model supports mid-conversation system messages and tool changes. The runner was created with the `inline-tools-2026-09-15` beta. The platform accepts that beta.

## Conditions for the compaction helper

Calling it makes the runner compact before its next turn, and it needs its own beta header. It's one of two compaction kinds. The other is compaction at a token threshold, where the API writes a summary once the conversation reaches a threshold that you can set. The two don't combine: a runner whose `context_management` holds a `compact_20260112` entry can't compact on demand. Pick one kind for each runner, and leave that entry out if you want to choose the moment yourself.